Whether a custom tool's input parameters arrive piece by piece can be set per tool in the Claude Messages API. By default the setting is null, and the beta headers decide the behavior. A developer who wants parameters streamed while they are generated, with on-the-fly type inference and no buffering of the full JSON output, sets it to true. To turn streaming off for one tool even while the fine-grained-tool-streaming beta is active, the value is false. The field on the `Tool` object is `eager_input_streaming`.

```json
"eager_input_streaming": false
```